# Practice exercises: plugin configuration and the message union in the Python Agent SDK

These exercises use the Claude Agent SDK for Python, installed with `pip install claude-agent-sdk` inside a virtual environment.

**Exercise 1.** Describe two plugins, one in `./my-plugin` and one in `/absolute/path/to/plugin`.

*Solution.* Plugins are written as a list of `SdkPluginConfig` dicts, one per plugin directory:

```python
plugins = [
    {"type": "local", "path": "./my-plugin"},
    {"type": "local", "path": "/absolute/path/to/plugin"},
]
```

Both entries are valid, because `path` accepts a relative or an absolute location.

**Exercise 2.** Which values may `type` take in those dicts?

*Solution.* Only `"local"`. The TypedDict declares the field as a one-value Literal because the SDK currently supports local plugins alone:

```python
class SdkPluginConfig(TypedDict):
    type: Literal["local"]
    path: str
```

**Exercise 3.** Run a prompt, print the class of each message, and list every class name that could appear.

*Solution.*

```python
import asyncio
from claude_agent_sdk import query


async def main():
    async for message in query(prompt="Create a Python web server"):
        print(type(message).__name__)


asyncio.run(main())
```

`query()` yields `Message` values, and `Message` is the union of all possible messages. Its seven members are `ConversationResetMessage`, `RateLimitEvent`, `StreamEvent`, `ResultMessage`, `SystemMessage`, `AssistantMessage` and `UserMessage`. Two of the names end in `Event`, so a filter that matches only class names ending in `Message` would skip `StreamEvent` and `RateLimitEvent`, although both belong to the union.